**Plan review: sending release files from Claude Code to a connected app**

A teammate proposed this plan for a Claude Code terminal session using file transfers with connectors, the beta feature that sends files to an app from the connectors directory. It is rolling out gradually on Pro, Max, and Ultra, and is off on Team and Enterprise until an owner turns it on.

> Set the connector's tool to "Always allow," switch to Auto mode, and have Claude send 12 build files, the `.env` file, and a file from a folder outside my home folder, all with no prompts.

**Comment 1: the first send will prompt.** Claude asks before the first file goes to each app, whether or not Auto mode or "Always allow" is in effect. Only later sends may skip the question, depending on permission settings.

**Comment 2: twelve is too many.** Claude Code on a computer sends at most eight files at a time, each up to 500 MB. Chats and Claude Code on the web allow 10 files and 500 MB in total, with attached files up to 400 MB each, so they can't take the batch either. Split it, and remember that the app may set a lower size limit or accept only some file types.

**Comment 3: `.env` will probably be refused.** Claude Code declines most files named like credentials, including `.env` and `.pem`, unless you attached them yourself.

**Comment 4: the outside file needs preparation.** A file beyond your home or temporary folder requires adding its folder with `/add-dir` first. Claude Code also asks before sending any file outside your working folders, even in Auto mode or with "Always allow," unless you bypass permissions.